**`traces.endpoint_url`**

`traces.endpoint_url` gives the separate traces URL of a telemetry destination in the `platform_telemetry_destination_created` activity of Anthropic's Compliance API (`GET /v1/compliance/activities`). It contains the scheme, host and port with no path, for example `"https://collector.example.com"`, although older events can carry the whole URL as stored. The field is omitted when the destination has no separate traces URL. Traces then go to the whole endpoint URL plus `/v1/traces`.